**Worked example: the conversation log of a streaming build agent on the Claude API**

A build agent streams its responses, uses thinking (reasoning that Claude returns in signed `thinking` blocks) and starts long test runs as async tool calls. Here is how its `messages` list should change at four moments.

**A response finishes streaming.** The agent lets the SDK's helper assemble the message. The helper retains the `signature_delta` event, so the block's signature is intact. Without it, the next request would fail with ``Invalid `signature` in `thinking` block``.

**The turn is appended.** It holds two consecutive thinking blocks, one of them `redacted_thinking`. Both are stored in their original order. Removing, swapping or rewording either one brings a 400: "`thinking` or `redacted_thinking` blocks in the latest assistant message cannot be modified. These blocks must remain as they were in the original response."

**Compaction fires at the token threshold while a test run is in flight.** From then on, the agent treats that async call and its latest result as fixed entries in `messages` (named `Messages` in the C# and Go SDKs). When the run reports again, the new result is sent in a new block. Changing or deleting the call is one way to get an error containing `The block is bound to a different conversation`.

**A response hits `max_tokens` during reasoning.** Its last block is thinking. A request that ends on that message is rejected with the 400 ``The final block in an assistant message cannot be `thinking`.`` The agent removes the truncated message and resends with a higher `max_tokens`. Adding a `user` message after it would also be accepted.